`self-hosted-runner` is the `claude` subcommand for the runner, the process that executes cloud sessions in a Claude Code self-hosted environment (public beta on Team and Enterprise plans). The runner ships inside the standard `claude` binary, so any standard install method provides it. It requires Claude Code v2.1.224 or later, because earlier versions don't recognize the subcommand. The host also needs Git 2.24 or newer, and certain git options used in production deployments call for newer Git versions than that.